**`exportEnabled` in Claude Desktop on 3P**

`exportEnabled` is a setting under `claudeAiImport` in Claude Desktop on third-party (3P). It lets users export their data to a zip file and save it anywhere they can save files. The setting works only when `enabled`, also under `claudeAiImport`, is on. The zip file isn't encrypted, so passwords or API keys written in the exported content, such as sessions, project files, memory, or the arguments of local MCP servers, are copied as they are. Administrators should tell users to keep the file private and to delete every copy when they no longer need it.